**Interactive sessions authenticate but a background one doesn't**

Suppose `claude` authenticates fine in your terminal, yet a session running in the background cannot. Provided `/login` is done or an API key is configured, the remedy in Claude Code is to replace the supervisor process that runs background sessions and then restart the session:

```bash
claude daemon stop --any --keep-workers
claude agents
claude respawn <id>
```

The second command should follow the first within about a minute, and your message needs to be sent again afterward. This sequence fixes the `Not logged in` message in agent view, which is in research preview.